**Readying a PHP application to trace Claude requests**

To get spans for Claude requests in a PHP application that hasn't adopted the OpenTelemetry SDK, run two Composer commands:

```bash
composer require "anthropic-ai/sdk" "guzzlehttp/guzzle:^7"
composer require open-telemetry/sdk
```

Only applications without the OpenTelemetry SDK need the second line, which adds `open-telemetry/sdk` and the console exporter used for printing spans. The first line installs the Anthropic PHP SDK, `anthropic-ai/sdk`, along with Guzzle.